Walter, a network engineer at a port authority, receives a firewall request that reads "allow Claude." His first draft of the rule covers only traffic from the desktop app.

That draft covers half of the need. A Claude for Government fleet deployment must allow both the Claude Desktop app and users' browsers to reach the required hosts. The Claude for Government documentation lists those hosts, and Walter builds his rule from that list.

Browsers belong in the rule because they are part of signing in. After a user chooses Sign in with your organization, Claude Desktop shows a pairing code and the user finishes sign-in in the browser. Walter extends the rule so that the app and the browsers on each device can reach the listed hosts.